A crossword generator feeds Claude's shell commands to one running bash process. Some finish instantly and others take a while, and the developer can't find a signal that says a command's output is complete.

End-of-file won't serve, because a pipe to a live process never reports it. Anthropic's Python example for the Claude API's bash tool (`bash_20250124`) uses a sentinel, a marker line echoed after every command:

```python
def execute_command(self, command):
    sentinel = f"__CLAUDE_BASH_DONE_{uuid.uuid4().hex}__"
    self.process.stdin.write(f"{command}\necho {sentinel}\n")
    self.process.stdin.flush()

    output = []
    for line in self.process.stdout:
        if sentinel in line:
            break
        output.append(line)
    return "".join(output)
```

Here `self.process` is the long-lived bash process. The `uuid.uuid4().hex` suffix makes the marker unique for each call, and the loop gathers lines until one contains it. A command that never completes never reaches its sentinel, so a full implementation also needs a timeout that kills the shell and restarts the session.